**Q: I'd like an FAQ page on my site. I can just brainstorm ten questions that sound likely and have Claude answer them with the small-business plugin, right?**

The FAQ is a good idea, but brainstorming the questions goes against the plugin's advice. The content rewrite guide in the seo-ai-visibility skill of Anthropic's small-business plugin recommends pages organized around real questions. Its reasoning is that customers now ask questions out loud, so such a page performs for both people and machines. The questions should be ones the owner actually gets, pulled from email, the inbox, quote requests and reviews. The guide's warning about made-up questions is short: "Invented FAQs read like invented FAQs."